**Q: I'm a junior dev with no admin rights on our GitHub org. I sent a request so Claude could read our private repo. Does anyone actually see that, and when can I use the repo?**

Yes, it reaches someone. When you request access to a private repository through the Claude GitHub App because you don't have the permissions to grant it yourself, the administrators of your GitHub organization receive an email notification about the request.

Access then depends on their decision. Once the administrators approve the request, you'll be able to sync the repository and access it in Claude. If you're still waiting, ask one of them to look for that email.